When a subagent (an agent handling a delegated subtask) drifts off track or lacks context it needs, Claude Fable 5 should step in. The rest of the time it should "keep working while they run," having passed along the subtasks that are independent. A short delegation prompt sets both expectations and supplies explicit guidance on delegating, which suits Claude Fable 5 because it dispatches parallel subagents more readily than prior models.